Trials that run flow cytometry, microarray, DNA sequencing, immunology assays or pharmacokinetic studies have to document that work in the protocol. Each research assay is named, with the kind of specimen and estimated volume it needs, and with its assigned laboratory when several are involved. Preparation, handling, storage and shipment instructions get only a short explanation there, because the full discussion goes in the MOP, a separate study document. Section 8.2 of the protocol template in the clinical-trial-protocol skill of Anthropic's anthropics/healthcare repository groups these points under special assays or procedures.